Devi, a developer at a parcel broker, has been told to replace the company's file-drop exchange with partners by something that updates live. She has an AI coding tool available but is unsure how to phrase the request.

Anthropic's Code Modernization Playbook has a close match under integration modernization. In its sample scenario, a logistics company uses Claude Code, an agentic coding tool, to transform an FTP-based partner integration system into a modern REST API platform. The legacy system is written in Bash, and the REST API design that replaces it is written in TypeScript. The scenario's example prompt reads:

"Convert this FTP-based file exchange protocol to a REST API design that supports real-time updates"

That wording names the starting point, the target design and the real-time requirement. The playbook presents it as one example of the prompts used, within a sample scenario about an unnamed company.